**Save plugin** is the button that adds a customized plugin to your Claude account. It comes into play when a customize session finishes, at which point Claude shows a summary of what changed and presents the plugin as a file card in the conversation. You can click through the plugin's files and read them. Plugins added in Claude on the web or in Claude Desktop are saved to your account, not to your computer.